Search performance, website analytics and ad performance each appear in the name of a tool in one Claude marketplace plugin: `get_search_performance`, `get_website_analytics` and `get_ad_performance`. Two listing tools, `list_websites` and `list_connections`, sit in the same tool list. The plugin is OpenRush, which is described as providing SEO (search engine optimization) and competitor analysis with live search data.